In `/math-proof:siege` (math-proof plugin), a missing statement that has already been attacked in two earlier rounds triggers a stripped-down query. One worker receives only that statement, the chain's unproved step, and the statements of the cited ledger entries, with no proofs and no sketch. It must first derive for itself that the statement would complete the [GOAL], then attack it by a first move that none of the listed attempts used. If it finds the derivation fails or the statement implausible, it says so, and the judge acts on that result.